A furniture-assembly helper runs some sessions on Claude Opus 5.5 and others on Claude Sonnet 5.6. Its developer assumes that a handoff to Claude Opus 5.6 is a fresh start and a good moment to tidy the history.

It isn't. The Claude API's prefix check, which verifies that the `system` prompt, `tools`, and messages before a returned `thinking` block are unchanged, also covers blocks from before the switch when a conversation comes from Claude Opus 5.5, Claude Sonnet 5.5, or Claude Sonnet 5.6.

Past behavior differs by model. Claude Sonnet 5.6 already has the same append-only rule, and earlier turns must stay unchanged when the conversation changes models too. On Claude Opus 5.5 and Claude Sonnet 5.5, a request with edited history might return no error, so those sessions can carry an unnoticed edit that returns a 400 error by default on Claude Opus 5.6.